Validating an architecture, calculating its cost and writing good infrastructure code are separate needs, and one Claude plugin assigns each to a different MCP server. Real-time cost calculations come from `awspricing`, infrastructure-as-code best practices come from `awsiac`, and architecture validation together with AWS documentation comes from `awsknowledge`. These three servers together power the plugin named Deploy on AWS.